**I fixed a bug in a custom Skill inside Claude Code. How long until our API-based agent and the people on claude.ai see the fix?**

Waiting won't deliver it, because there is no propagation. Custom Agent Skills do not sync between surfaces, meaning the Claude API, claude.ai and Claude Code. A Skill added on claude.ai or in Claude Code does not appear in the API, and a Skill uploaded through the API does not appear on claude.ai or in Claude Code. Uploads and management are separate on each surface. To get your fix everywhere, upload the corrected Skill through the Skills API for the agent and update it separately on claude.ai.